An electricity retailer's Java bill explainer has an inspection screen that shows who spoke, what was said, and any extra properties on each message. After the move to the Claude API's Java SDK v3 (API version `2026-10-21`), the speaker column still works while the extra-properties column fails to build.

`MessageParam` is now a union of three role classes, and only some accessors stay on it. `role()` is unchanged. `content()` returns a `MessageContentParam`. On `BetaMessageParam` it returns an `Optional<BetaMessageContentParam>`, because a beta system message can have no content, so the screen has to handle the empty case.

The methods `_role()`, `_content()`, and `_additionalProperties()` moved to the class for each role. The code reaches that class through `asUser()`, `asAssistant()`, or `asSystem()`, so a customer's turn is read as `message.asUser()._additionalProperties()`.